The model-update skill in Anthropic's anthropics/financial-services repository reaches its conclusions in Step 5, Summary & Action. The step calls for an estimate change summary of one paragraph covering what changed, why, and what it means for the stock, and it asks, "Is this a thesis-changing event or noise?" It then addresses rating and price target: whether to maintain or change the rating, the new price target with its methodology if the target changed, and the upside or downside to the current price.